Why would a Ruby service start thinking after its model changed from Claude Opus 4.8 to Claude Opus 5, when no other line was edited? The defaults differ. Claude Opus 4.8, like Claude Opus 4.7, does no thinking unless the request asks for it. Claude Opus 5 treats a request that stays silent on the subject exactly as it treats `{ type: "adaptive" }`. The change comes from the absent `thinking:` argument of `client.messages.create` in the Anthropic Ruby SDK.